**Code review: unnecessary paging on a federation rule lookup**

A pull request adds a shell helper for the Claude API's List Federation Rule Workspaces endpoint (beta), which lists the workspaces where a federation rule is enabled. The helper is meant to run in a loop, with `CURSOR` refilled from each response's `next_page`:

```bash
curl "https://api.anthropic.com/v1/organizations/federation_rules/$FEDERATION_RULE_ID/workspaces?limit=100&page=$CURSOR" \
    -H 'anthropic-version: 2026-10-21' \
    -H "Authorization: Bearer $ANTHROPIC_API_KEY"
```

**Reviewer comments**

The author's reasoning is easy to follow. The endpoint does define an optional `limit` (results per page, from 1 to 100, defaulting to 20) and an optional `page` (an opaque cursor taken from an earlier `next_page`). Choosing 100 looks like a way to cut round trips. Neither parameter does anything on this endpoint, though. Both are accepted and have no effect, because the full set of workspace enablements is returned at once.

The loop can go as well. The response holds `data`, an array of `BetaFederationRuleWorkspace` objects, and `next_page`. Although `next_page` has the type string or null, this endpoint always sets it to `null`, so `CURSOR` would never receive a value.

Suggested replacement:

```bash
curl https://api.anthropic.com/v1/organizations/federation_rules/$FEDERATION_RULE_ID/workspaces \
    -H 'anthropic-version: 2026-10-21' \
    -H "Authorization: Bearer $ANTHROPIC_API_KEY"
```

Please also add a comment above the command stating that `$ANTHROPIC_API_KEY` must hold an OAuth access token scoped to `org:admin`. A reader could take the variable name to mean an Admin API key, which this endpoint does not accept.